Cheaper but still crashing: that is how a developer describes an airline crew-rostering agent on the Claude API after she cached its tool definitions. The bill dropped, yet long rostering jobs still run out of room. The result makes sense, because prompt caching changes what repeated tokens cost on later requests and leaves the number of tokens in the context window untouched.

To free space on Claude Platform, she needs one of the other three approaches. Tool search holds tool definitions back until Claude asks for them. Programmatic tool calling runs a chain of calls as one script, so the intermediate results never enter the conversation history. Context editing deletes old `tool_result` blocks (the outputs returned from tool calls) that are already there. She keeps caching for the savings and adds whichever of the three matches where her tokens go.